HTTPS is required in the URL that a developer supplies when logging in from a terminal to a self-hosted Claude Managed Agents server. The exceptions are `localhost`, `127.0.0.1` and `::1`, the only hosts that may be addressed with `http://`. During the login, the identity provider's sign-in page appears in a browser, and an `ant` CLI profile named `cma-server` is written afterward. The command that carries this out is `cma-server-admin login`, as in `./cma-server-admin login https://cma.example.com`.